**Three tickets for a genealogy tool, one place to start**

A family-history app asks Claude to reconcile conflicting census and parish records. Its backlog has three tickets: let Claude reason through hard cases, show that reasoning to hobbyists while it is produced, and report how many tokens the reasoning consumes. The developer assumed that each would need separate research.

All three belong to working with thinking blocks, the blocks that carry Claude's reasoning on the Claude API. Anthropic's cookbook "Work with thinking blocks" covers them together:

- using adaptive thinking, for the reconciliation itself;
- reading and streaming Claude's reasoning, for the live display;
- counting the tokens that the reasoning takes, for the usage report.

The developer can work through that one cookbook with a sample pair of conflicting records and address the three tickets in order.